Whether a Claude API refusal can hand back a credit token depends first on which model refused. In the Opus family, `claude-opus-5`, `claude-opus-5-5` and `claude-opus-5-6` qualify. Sonnet is covered by `claude-sonnet-5-5` and `claude-sonnet-5-6`. For Fable the list is `claude-fable-5`, `claude-fable-5-1` and `claude-fable-5-2`, and for Mythos it is `claude-mythos-5-1` and `claude-mythos-5-2`. These are the supported models for fallback credit redemption, which is in beta.